`updated_at.gte` or `updated_at.gt` must accompany `order_by=updated_at` on the Claude Compliance API's `GET /v1/compliance/apps/sessions/remote`. That ordering serves polling for remote sessions (sessions that run in the cloud) with new activity, and it tolerates just one additional filter, `organization_ids[]`. Leaving out the bound, or adding any other filter, returns a 400 `invalid_request_error`:

```text
order_by=updated_at requires updated_at.gte or updated_at.gt, and allows no other filter except organization_ids[].
```